**`anthropic.BetaToolResultBlockParamContentUnion` and Go tool handlers**

`anthropic.BetaToolResultBlockParamContentUnion` is the result type of a handler, the function that the Claude Go SDK's tool runner (beta) executes when Claude calls a tool. A handler receives a `context.Context` and its input struct, and returns this union together with an `error`. For a text result, set `OfText` to a pointer to `anthropic.BetaTextBlockParam` and return `nil` as the error. `MyInput` stands for your own struct.

```go
func(ctx context.Context, input MyInput) (anthropic.BetaToolResultBlockParamContentUnion, error) {
	return anthropic.BetaToolResultBlockParamContentUnion{
		OfText: &anthropic.BetaTextBlockParam{Text: "20°C, Sunny"},
	}, nil
}
```